**Admin question: can I turn Claude Cowork off for my org, or give it to some teams and not others?**

Both are possible. Admins can toggle Claude Cowork off for their organization at any time in Admin Settings. To handle access team by team rather than all at once, admins can manage Cowork access across teams with role-based access controls. Cowork is the capability that lets Claude take real actions on files and in connected tools. Anthropic also says that Team and Enterprise admins can manage spend limits and control tool permissions by department.